For a script to pull activity records (the Activity Feed) from a Claude Console organization, the timing of its credential matters. The records are read through the Compliance API, and the credential that can read them is one created at some point after that API was turned on. The credential type is a Console Admin API key, which only admins of the organization create.